A security lead worries less about single bugs than about chains of small weaknesses that an attacker could link together. Her company keeps its code in GitHub and Azure DevOps, and she wants the worst problems to end up in engineers' work queues.

Rubrik Code Guardian fits this concern. It is one of the products that Anthropic announced for Claude Marketplace, its catalog of partner tools and services, on November 4, 2026. Anthropic says that it uses frontier AI models from Anthropic to review a secure copy of GitHub or Azure DevOps repositories for multi-step attack paths.

Once issues are found, Rubrik Code Guardian helps security and engineering teams rank them by severity and turn the confirmed critical ones into tracked tickets. The security lead can request to buy it from Rubrik's listing on Claude Marketplace.